# Questions and Answers Before Accepting the EFS Terms

These answers are for companies planning to offer Enterprise Frontier Safeguards (EFS) to their customers on Claude Platform.

**Is Anthropic's approval enough to offer EFS in any product?**
Approval to offer EFS is required before setup begins, but it has a boundary. Not every approved company may offer EFS for a promptable offering. The setup itself belongs to an Organization Admin working in the organization that carries customer traffic.

**We already use EFS internally. Can we start offering it?**
If the organization has, or previously had, EFS for your own use alone, your Anthropic account team needs to confirm that you can offer it to customers. Companies with no account team contact Anthropic's sales team.

**Do customers' use and our use need separate terms cards?**
No. The terms on the **Enterprise Frontier Safeguards** card, found under **Programs** in the Verification Portal (portal.anthropic.com), cover both. Other terms cards relate to separate terms. After accepting, follow the EFS card's setup steps until they hand you over to the Claude Console.

**What does confirming "no PHI" do?**
Stating that an organization does not process protected health information (PHI) rules out HIPAA readiness for it. An organization that does process PHI gets no EFS. If customer traffic contains PHI, plan the split before accepting.

**Is there a case where we should not make that confirmation?**
Yes. A company holding a Business Associate Agreement (BAA) with Anthropic together with Legacy Zero Data Retention (ZDR) should put EFS in a new organization. It should not confirm its current organization as PHI-free in the portal or via its account team.